Late on a release night, Lucía, a support engineer at an online music school, hits a video error she has never seen. She wants two things: the vendor's own documentation, and a place where other developers discuss such problems.

The school's lessons run on Zoom Video SDK, and the Zoom plugin for Claude names both resources in its `build-zoom-video-sdk-app` skill. The official Zoom Video SDK documentation is at https://developers.zoom.us/docs/video-sdk/, and the Zoom developer forum is at https://devforum.zoom.us/.

Inside the plugin, the skill also links `references/troubleshooting.md` for common issues and solutions and `references/forum-top-questions.md` for common forum question patterns. Lucía can check those files and the official documentation, then take the question to the forum if it remains unanswered.